**Q: I'm an Admin in our Claude organization and assumed I could pick our support contacts myself. Which roles can, and on what plan?**

The roles that can configure it are Primary Owner and Owner, so as an Admin you'd ask one of them to make the change. The Support contacts setting, which determines which members can reach Anthropic's human support team, is available on the Claude Enterprise plan. Configuring the setting and receiving human support are separate matters: an Admin can have access to human support when the Always include Admins and Owners option is checked, but the setting itself is configurable by Primary Owners and Owners.